**Q: We're building a little dashboard off the compliance activity feed and I'd love a row every time somebody kicks off a Claude Code Security scan. What event am I looking for, and how do I group rows by project?**

The event is `claude_code_security_scan_created`, which the Compliance API's `GET /v1/compliance/activities` endpoint returns when a Claude Code Security scan was started. It has two identifiers that are easy to mix up. `scan_id` is the tagged ID of the scan that was created, and `scan_project_id` is the tagged ID of the scan project that the scan belongs to. Key each dashboard row on `scan_id` and group the rows by `scan_project_id`. Pass the type in `activity_types[]` to fetch only scan starts.